**Which tools should I hook up to Claude Cowork if I want it to write our design spec? And do I need Figma?**

Add a connector for each tool you want Claude to use. Three are suggested for the design spec workflow:

- **Slack** lets Claude read the project channel and the DM threads where the real decisions were made.
- **Notion** lets it pull the meeting notes and the PRD draft, then write the finished spec back to the project page.
- **Figma** is optional. With it, Claude can reference the exploration frames and pull screenshot annotations into the spec.

So you can leave Figma out. You control permissions and access for the systems that Claude Cowork works with.